**The user's memory setting before first opening Claude Enterprise**

Each user's memory setting should be on before they first open Claude Enterprise in Claude Desktop, in organizations where Anthropic has turned on the migration of memory from Claude Desktop on a cloud provider. Claude Desktop can begin moving migrated projects to the user's Claude account within minutes of that first opening, and a project that moves while memory is off goes without its memory. Unless memory is already on for them, have users turn it on at claude.ai in a browser first.